Whether a retrieval augmented generation (RAG) application fetches the relevant chunks and whether Claude's final answer is correct are two different measurements. Anyone testing such an application should score them independently, once for retrieval performance and once for end-to-end performance. The Claude Cookbook RAG guide of July 2, 2024 describes this split as critical and builds its evaluation around it.